**Q: I figured that once I put a VAT ID into Claude Console, that number decides which tax jurisdiction we fall under. Is that how it works?**

No, the billing address is what decides it. For a Claude Console organization, the billing address determines the tax jurisdiction. The tax or VAT ID is something you enter at sign-up, when the optional field is offered for your address, or later on the Organization page at platform.claude.com/settings/organization. If you think your organization is in the wrong jurisdiction, check the billing address. The Claude Help Center article "Understanding your billing address and tax calculation" explains how to view or update it.